**Sign-in through a provider that other companies also use**

A startup's code-review bot signs in to self-hosted Claude Managed Agents 0.17.0 with GitHub Actions tokens, and its staff sign in with Google. A separate internal service inspects the tokens that agents present and blocks some of them. The team is preparing for 0.20.0.

Two checks apply when upgrading from 0.17.0 or earlier. Google and GitHub Actions are issuers that many organizations share, so the team has to restrict who receives a role. Skipping this has two possible results: the server might fail to start, or outsiders might manage to sign in.

The second check concerns the service that verifies agent tokens. Its rules need updating for the new claims, the fields that a token carries. If the rules stay as they are, a deny rule written against the `sub` claim lets tokens pass.